**Does the hard-delete block reach `slab/` when it's nested under `safeguards-data/`?**

*New to this. Our bucket has the nested layout.*

Yes. If an Amazon S3 bucket for Enterprise Frontier Safeguards (EFS, in beta) uses `safeguards-data/`, the prefixes under it follow the same data-removal and version-protection rules as their matches at the top of the bucket.

So under `safeguards-data/slab/`, only the lifecycle rules can permanently delete an object version, provided versioning is on and the bucket policy keeps its `NobodyHardDeletesSlabVersions` statement. Under `safeguards-data/media/`, the media-erasure role can permanently delete versions, as it can under `media/`. A delete by Anthropic's maintenance role adds only a delete marker in either location, and the lifecycle rules remove the old version at least 3 days later.